A new operations analyst at a freight company, Sibusiso, writes a script to adjust how Claude behaves in dozens of Slack channels. The first change he sends is rejected with HTTP 403, and he suspects that his API key is short of a permission.

The error code settles it. The beta Claude Tag API answered `claude_tag_writes_not_enabled`, which means that changes through the Claude Tag API are not enabled for the organization. A key lacking the `write:claude_tag` scope is reported under a different 403 code, `api_key_scope_missing`. The details here, of type `BetaClaudeTagWritesNotEnabledErrorDetails`, repeat only the code:

```json
{"error_code": "claude_tag_writes_not_enabled"}
```

Since both cases share the status 403, Sibusiso makes his script branch on `error_code`, and it reports this case as a condition of the organization instead of a fault in the key.